**`organization().plugins()` in the Anthropic Rust SDK**

`client.beta().organization().plugins()` manages organization plugins in the Anthropic Rust SDK. On this beta resource, `create(PluginCreateParams)` sends `POST /v1/organizations/plugins`, `retrieve(PluginRetrieveParams)` sends `GET /v1/organizations/plugins/{plugin_id}`, and `update(PluginUpdateParams)` sends `POST /v1/organizations/plugins/{plugin_id}`; each of the three returns `BetaPlugin`. `list(PluginListParams)` sends `GET /v1/organizations/plugins` and returns `Page<BetaPlugin>`. `delete(PluginDeleteParams)` sends `DELETE /v1/organizations/plugins/{plugin_id}` and returns `BetaDeletedPlugin`.

```rust
// params: PluginCreateParams
let plugin = client
    .beta()
    .organization()
    .plugins()
    .create(params)
    .await; // BetaPlugin
```